Keychain on macOS and DPAPI on Windows are the operating-system secure storage mechanisms that Claude Desktop on 3P with Amazon Bedrock uses for in-app AWS sign-in. When a user finishes signing in through IAM Identity Center, the app keeps two tokens, the access token and the refresh token, and stores both encrypted with that secure storage. It then dismisses the **Sign in with AWS** page.